Events in a Claude Managed Agents session with async tools (beta) keep their usual types: a call that runs emits the same types of events as in any other session. No event shows a script, the short code that the agent writes to call tools, or a script's output. What changes is the order, because events from the agent's other work can come between a call and its result.